**Q: For interference with prospective economic advantage, I assume intentional disruption is enough under the claim-chart templates in Anthropic's litigation-legal plugin. Right?**

No. The template's third element calls for intentional, wrongful acts designed to disrupt, with wrongful meaning independently tortious or unlawful. Its jurisdiction caveat adds that California and several other states require the interfering conduct to be "independently wrongful", meaning a separate wrongful act beyond the interference itself.

The full baseline, from Restatement (Second) of Torts § 766B, has five elements: an economic relationship with probability of future economic benefit, the defendant's knowledge of the relationship, those intentional and wrongful acts, actual disruption, and damages. As with every template in the claim-chart skill, the local pattern instruction or statute controls.